Grant officers at a small arts nonprofit use an assistant on Claude Sonnet 5.6 to find funding and compare it with past applications stored as files. Before launch, the developer sketched an extra planning layer that would guess which lookups to start together, assuming the model would request one tool at a time.

That layer may not be needed. Claude's latest models make parallel tool calls with no special prompting: when several calls don't depend on one another, the model issues them at the same time. During research it runs multiple speculative searches, for instance one for foundations, one for city programs and one for corporate sponsors. It also reads several files at once so that it builds context faster. The behavior applies to independent calls and is steerable, so a prompt can make Claude parallelize more or less than it does by default.